Tracing a web search back to the code that launched it is possible in Claude Messages API responses that use dynamic filtering. That feature, in `web_search_20260209` and later for Claude 4.6 and later models and Claude Mythos Preview, lets Claude write and run code that filters search results; it is absent on Microsoft Foundry and on Google-managed Claude Models on Google Cloud. The response includes result blocks from the code execution tool alongside nested `server_tool_use` and `web_search_tool_result` pairs. Every such pair identifies its originating code execution call in a field named `caller`.